**`thread.update(...)`**

`thread.update(...)` changes fields on an SDK message thread helper, the object that manages a message thread (Claude API beta `message-threads-2026-08-12`, which stores a conversation server-side between turns). The call makes no request, and the new values hold for all later turns. Python, TypeScript and Ruby use the form above. The remaining SDKs differ, and Go assigns to the params directly:

```
C#    thread.Update(p => p with { ... })
Go    thread.Params.MaxTokens = ...
Java  thread.update(b -> ...)
PHP   $thread->update([...])
```